Server-sent events (SSE), the normal streaming flow of the Claude API, also carry the events for server tools, which the API runs itself. A `server_tool_use` block that Claude calls directly streams the way a client `tool_use` block does: `content_block_start` first, then `input_json_delta` events. The tool's result block has no deltas and is delivered complete in one `content_block_start` event. Certain tools use their own event names where they differ from this pattern.